A transcript from a Claude Managed Agents session stays stored until you delete it, and the session itself is a stateful resource. On data retention, this beta feature is classed as not eligible for ZDR, which stands for zero data retention. The only case outside that classification combines two conditions: the Managed Agents deployment is self-hosted, and it falls under Legacy ZDR.